**Answering someone's feedback on a Claude deck or design by keyboard**

Reading and answering a comment on a Claude Slides deck or a Claude Design design takes four keys, once the header's "Comment" button has turned comment mode on. Tab brings you to the author-named marker for the comment. Space or Return (Enter on Windows) opens it. Escape backs out in two stages, first to the marker and then out of comment mode. Return also sends what you type in the place where focus lands when the comment opens, which is its reply field.